`BetaToolResultBlockParam.Content` is what a tool returns under the beta tool runner in the Claude API's Java SDK, and it can be built with `ofString()` or `ofBlocks()`. For prompt caching, `ofBlocks()` is the one to use, since it accepts a text block on which `cacheControl` can be set. This inner placement is needed because the Java runner does not currently support `cache_control` on the outer `tool_result` block.